Lucía manages lab workstations and has set `DISABLE_AUTOUPDATER` and turned auto-update off for the lab's marketplace. A script still fires shortly after each Claude Code session starts, and she wants it to run only when someone asks.

The script belongs to a plugin with a `command` source, where Claude Code runs a command and installs the directory it prints. Claude Code re-runs that command once per session in the background, and this run depends neither on the marketplace's auto-update setting nor on `DISABLE_AUTOUPDATER`.

The variable that stops it is `CLAUDE_CODE_DISABLE_NONESSENTIAL_TRAFFIC`. With it set, Claude Code skips both background runs: the per-session one, and the one at startup or on `/reload-plugins` when an enabled plugin's installed version is missing from the plugin cache. Explicit installs and updates of the plugin still run the command, which matches what Lucía wants.